**Nobody on my team remembers setting a guest policy, yet a channel shows `restrict`. Did an admin do it quietly?**

Check the setting's source first. In the Claude Tag API (beta, Claude Enterprise organizations only), a source of `{ "type": "default" }` means that no level sets the value and the built-in one applies. This excerpt of an example channel, read with `include_inherited` set to `true`, has three such settings:

```json
{
  "settings": {
    "environment_id": null,
    "guest_policy": { "type": "restrict" },
    "reply_mode": null
  },
  "sources": {
    "environment_id": { "type": "default" },
    "guest_policy": { "type": "default" },
    "reply_mode": { "type": "default" }
  }
}
```

In that example, `restrict` and both `null` values are built-in. If your channel's `guest_policy` source is also `default`, then the channel, the workspace and your Slack defaults all leave it unset.